**How to retry a refused Claude Opus 5.5 request in your own code**

Claude Platform's refusals and fallback feature exists to get an answer from another model when the requested Claude model declines. You can write that retry yourself. The job has three parts: notice the refusal, resend to a second model, and stay on that model afterward.

1. **Detect the refusal.** Your code checks whether Claude Opus 5.5 declined before it treats the response as an answer.

2. **Pick the second model.** A retry that redeems fallback credit with a credit token must go to a permitted fallback model, which for Claude Opus 5.5 means `claude-opus-5` or `claude-opus-4-8`. A retry without a token can go to any model.

3. **Adjust the model-dependent fields.** The second model validates the retry like any other request. These are the relevant fields for a retry on Claude Opus 4.8:

```json
{
  "model": "claude-opus-4-8",
  "thinking": {"type": "adaptive"}
}
```

   Claude Opus 4.8 runs without thinking when the `thinking` field is absent. To keep thinking, send `{"type": "adaptive"}` on the first request as well, since adding it only on the retry fails a credit token's match. Remove `fallbacks` when you send a token, and delete `speed: "fast"` unless you have fast mode on the second model.

4. **Handle earlier thinking blocks.** With a token, send `thinking` and `redacted_thinking` blocks unchanged, because removing them fails the match. Without a token you may keep or remove them; keep them when the second model can read them.

5. **Continue on the model that answered.** Follow-up turns go to whichever model gave the answer. If Claude Opus 4.8 replied, record that in your conversation data and set `model` to `claude-opus-4-8` (or its ID on your platform) for the user's next messages.